Everything at a print-on-demand shop goes through one pooled database address, including the migration step that runs when its self-hosted Claude Managed Agents deployment is upgraded. The pooler is in transaction mode, and the shop is coming from release 0.16.0.

For upgrades from 0.17.0 or earlier, a migration that connects through a pooler in transaction mode is one of the cases where the migration or the server fails. The migration needs a direct connection to the database, and it has a setting of its own for that:

| Platform | Setting |
| --- | --- |
| Kubernetes | `migrate.database.url` in the server values file |
| Docker Compose | `store.migrate_database_url` |

The shop runs Docker Compose, so its developer puts the database's own address in `store.migrate_database_url`. He makes the change in the new release's files while the old release is still running.